**Questions a university might ask about Claude and Canvas**

*Which Anthropic offering applies to our university?*
The one to look at is Claude for Education, which Anthropic provides for use in a university setting.

*Our campus runs Canvas. Can Claude be set up there?*
Yes. Canvas by Instructure is a place where the Claude LTI can be set up. "Claude LTI" is the name of the Claude for Education component that is configured in Canvas, and the Claude Help Center has an article devoted to that setup.

*Who gets Claude for Education started at the university?*
That work falls to people in one of two roles, Owner or Admin. The Help Center's getting-started article for Claude for Education is addressed to those two roles.

*I only want to use Claude for Education, and I am not setting it up. Where do I look?*
A different Help Center article covers using Claude for Education at a university. It sits in the same Claude for Education collection as the getting-started article for Owners and Admins, the article on the Claude LTI in Canvas, and an article on who owns and manages the data of a Claude for Education account.